**Operator duties for isolating Claude Managed Agents sandbox nodes**

Installing the `cma-sandboxes` chart does not finish the job of isolating nodes for Claude Managed Agents on Kubernetes. The operator places sandboxes on a dedicated, tainted node pool that the dispatcher and other workloads stay off, and updates `egress.clusterCIDRs` as needed after any change to the cluster's IP ranges. Regular updates of the node kernel and the sandbox runtime are also the operator's work, as both projects ship fixes regularly and an escape would come from a bug in either. That runtime, which separates model-authored commands from the kernel and which the chart can only ask for, is gVisor.